An architecture firm's internal tool works with project briefs. Its developer is adding a simple management screen where staff can send a brief to Claude Platform, see what has been sent so far, and remove briefs for finished projects.

The Claude Files API covers those three actions with three endpoints:

```
POST   /v1/files
GET    /v1/files
DELETE /v1/files/{file_id}
```

The upload button calls `POST /v1/files`, the UploadFile operation. The overview table is filled by ListFiles, a `GET` on the same path. Removal uses DeleteFile, which puts the ID of the file in the path. The Files API is out of beta, so these requests need no `anthropic-beta` header; they do need an `anthropic-version` header and an API key.